Marta leads a small backend team and won't let an AI agent edit the team's repository until she has seen one of its changes undone. File checkpointing in the Claude Agent SDK provides that undo, and a small trial shows it. With the SDK installed first, she creates a little utility file, `utils.py` (or `utils.ts` in TypeScript), and runs a script that has the agent add doc comments and then asks whether to rewind. Answering yes restores the file to its original state. Rewinding changes only files on disk, so the conversation history stays intact.

```python
# utils.py
def add(a, b):
    return a + b
```

```python
import asyncio
from claude_agent_sdk import ClaudeSDKClient, ClaudeAgentOptions, UserMessage, ResultMessage


async def main():
    options = ClaudeAgentOptions(
        enable_file_checkpointing=True,
        permission_mode="acceptEdits",
        extra_args={"replay-user-messages": None},
    )
    checkpoint_id = None
    session_id = None

    async with ClaudeSDKClient(options) as client:
        await client.query("Add doc comments to utils.py")
        async for message in client.receive_response():
            if isinstance(message, UserMessage) and message.uuid and not checkpoint_id:
                checkpoint_id = message.uuid
            if isinstance(message, ResultMessage):
                session_id = message.session_id

    if checkpoint_id and session_id:
        response = input("Rewind to remove the doc comments? (y/n): ")
        if response.lower() == "y":
            async with ClaudeSDKClient(
                ClaudeAgentOptions(enable_file_checkpointing=True, resume=session_id)
            ) as client:
                await client.query("")
                async for message in client.receive_response():
                    await client.rewind_files(checkpoint_id)
                    break


asyncio.run(main())
```